**The `keys` array in `inline` mode**

`keys` holds the JWK objects you supply for a Workload Identity Federation issuer on Claude Platform in `inline` mode. Copy the array from the JWKS document, without its wrapper object:

```json
{ "type": "inline", "keys": [...] }
```

Anthropic makes no outbound request and uses `issuer_url` solely for comparison with `iss`. The mode fits air-gapped environments, self-managed Kubernetes clusters with cluster-internal issuer URLs, and explicit control over key rotation. Keys never refresh automatically: after the identity provider rotates them, update the issuer configuration with the new JWKS or every exchange fails signature verification.